**Counting silent steps to prompt an update from Claude**

Picture a research assistant built on the Claude API that has made one tool call after another while its user sees no word about progress. The application can keep a tally of those silent tool-calling steps and use it to decide when a reminder is due. The reminder is a request for Claude to report on its work, and the vehicle for it is a turn-scoped system message. Anthropic shows the pattern in the thinking example named "Reminding a quiet agent to send progress updates."